**Q: I've run workloads on AWS for years. My understanding is that Caylent holds AWS partner status and is also an Anthropic services partner. True?**

True, according to Caylent's listing on the Claude marketplace's Service partners page, where it appears in the Preferred tier. Caylent names three designations: AWS Premier Tier Services Partner, Anthropic Preferred Services Partner and AWS Managed Services Provider. It says it combines deep Anthropic and AWS (Amazon Web Services) expertise with proprietary accelerators and an agentic delivery system. The company calls itself an operating partner that customers trust to build, run and evolve intelligent systems at scale.